Staff at a property management company keep copying listings from websites and pasting them into Claude by hand, because they aren't sure Claude can visit the pages itself. Their owner, on a Team plan, wants to know what the choices are.

In Cowork, Claude has two ways to open websites. One is a browser built into the Claude desktop app. The other is Claude in Chrome, which works in each member's own Chrome browser. Owners on Team and Enterprise plans are not forced to pick a single one: they can enable the built-in browser alone, Claude in Chrome alone, both together, or neither. The owner here enables both, so a leasing agent can use whichever suits the job.